# Questions and Answers: Working With a Trained MultiVI Model

These answers concern the MultiVI reference in the scvi-tools skill of the bio-research plugin (anthropics/knowledge-work-plugins). MultiVI is a deep generative model that learns a joint latent representation from RNA-seq and ATAC-seq of the same cells, and `analyze_multiome` is the reference's complete pipeline function.

**Where does the joint representation end up?**
The pipeline places it in `mdata.obsm["X_MultiVI"]` and clusters on it:

```python
mdata.obsm["X_MultiVI"] = model.get_latent_representation()

sc.pp.neighbors(mdata, use_rep="X_MultiVI")
sc.tl.umap(mdata)
sc.tl.leiden(mdata)
```

**How are the clusters plotted?**
In the usage example, `analyze_multiome(adata_rna, adata_atac, batch_key="sample")` is followed by `sc.pl.umap(mdata, color=['leiden', 'sample'])`.

**Can the model help find regulatory relationships?**
The reference describes peak-to-gene linking for that goal. For peaks near gene promoters, imputed accessibility from `model.get_accessibility_estimates()` is correlated with imputed expression from `model.get_normalized_expression()`.

**Is there a ready function for that?**
Only an outline exists. `link_peaks_to_genes(model, mdata, distance_threshold=100000)` accepts the trained MULTIVI model and the MuData object, and by default allows at most 100,000 bp between peak and gene. Its intended output is a DataFrame of peak-gene links, but the correlation is left unimplemented and needs genomic coordinates.

**What explains unstable training?**
The reference's troubleshooting table points to imbalanced modalities and suggests normalizing feature counts.

**Why would the RNA and ATAC data have different cell counts?**
According to the same table, cells are missing in one modality, and the solution is to analyze only the cells that both share.